**I showed Claude Opus 4.8 how to reformat the opening section of a report and the other nine came back untouched. Bug?**

It is expected behavior. Claude Opus 4.8 does not silently generalize an instruction from one item to another. If your request concerned the opening section, the model treats that section as the whole job.

To cover the full report, put the scope in the prompt:

```text
Apply this formatting to every section, not just the first one
```

The same habit applies to any repeated item, whether table rows, slides or files: say which ones the instruction reaches. This literal reading in Claude Opus 4.8 is most pronounced at lower effort levels.